Skill name collisions are allowed in Claude Managed Agents (beta). A `verify` skill from a mounted GitHub repository's `.claude/skills/` and an organization's `verify` skill from the Skills API both appear, at different paths, and the agent's model, such as `claude-sonnet-5-5`, picks one based on the request. If two mounted repositories ship a skill with the same name, both are announced with their distinct mount paths. Repository skills are discovered only on `anthropic_cloud` environments.